A service that routes Claude API requests among Sonnet 4.6+, Opus 4.6+, Mythos 5/5.1/5.2 and Fable models can share one thinking configuration across all of them. No token budget is part of it. The value to send is `thinking: {type: "adaptive"}`. Any route to a Claude model older than these needs `thinking: {type: "enabled", budget_tokens: N}` in its place.

```typescript
thinking: { type: "adaptive" },
```